Params structs in the Anthropic Go SDK are specific to each Claude Managed Agents call and occupy the last argument position. The four calls listed here all live under `client.Beta`, the beta namespace.

| Params struct | Call |
|---|---|
| `anthropic.BetaAgentUpdateParams` | `Agents.Update` |
| `anthropic.BetaAgentVersionListParams` | `Agents.Versions.ListAutoPaging` |
| `anthropic.BetaAgentArchiveParams` | `Agents.Archive` |
| `anthropic.BetaSessionEventSendParams` | `Sessions.Events.Send` |

The struct is supplied even when there is nothing to set, as in this archive call:

```go
_, err = client.Beta.Agents.Archive(ctx, agent.ID, anthropic.BetaAgentArchiveParams{})
```